Correct `---` markers show only that a Claude Code slash command's YAML frontmatter is opened and closed, so the fields between them get a check of their own. A tester confirms that each field has the right type, that each value lies in a valid range, and that no required field, where one exists, is missing. Anthropic's plugin-dev plugin names this stage Level 2, frontmatter field validation, in the testing-strategies.md reference of its command-development skill.